**Q: As I understand it, the re:Invent 2025 long-horizon coding agent demo polls for new work every five minutes. Is that right?**

Yes. The CLAUDE.md of the archived anthropics/riv2025-long-horizon-coding-agent-demo repository lists three GitHub Actions workflows in its workflow table, and the first is that poller:

- `issue-poller.yml` runs on a cron every 5 minutes, finds approved issues and triggers the agent builder.
- `agent-builder.yml` runs on `workflow_dispatch` from the poller and invokes a Bedrock AgentCore session.
- `deploy-preview.yml` runs on a push to the `agent-runtime` branch, builds the generated app and deploys it to CloudFront.

Only the poller is scheduled. The builder waits for a dispatch, and the preview deployment waits for a push to `agent-runtime`, the branch where the agent commits its output.